**User approval before cost basis changes in TRES Finance**

Switching the costing strategy, recording a reevaluation, setting spec-ID lot rules, editing fiat values in bulk and starting a calculation are all mutations in TRES Finance. When Claude works through the TRES Finance plugin for Claude Code, it is instructed to get the user's confirmation ahead of every such mutation, without exception. That instruction is the guardrail titled "Confirm before writes" in the tres-cost-basis skill.